A Video SDK App is required for using Zoom Realtime Media Streams (RTMS) with Zoom Video SDK, according to the zoom-rtms skill in the Zoom plugin for Claude. Its credentials are an SDK Key and SDK Secret, not an OAuth Client ID and Secret. The skill adds that once the connection is made, the protocol is identical to the one used for meetings.